**Q: Zoom meeting bot on Linux. What's the overall flow, start to finish?**

A: Five stages, as laid out in the Meeting SDK Bot (Linux) guide of the Zoom plugin, a partner-built Claude plugin in anthropics/knowledge-work-plugins:

1. Pre-join REST API calls, which fetch the meeting schedule and an OBF ("on behalf of") token for a user.
2. Joining with retry, repeated until the owner is present or the attempts run out.
3. Starting raw recording and subscribing to raw audio and video.
4. Processing the media streams, with PCM audio and YUV420 video frames.
5. Mid-meeting connection monitoring, which detects disconnections, retries with exponential backoff and stops after a set number of reconnection attempts.